# Troubleshooting briefing: a TRES Finance export that produced no report

The tres-report-create skill, part of the TRES Finance plugin for Claude Code, triggers report exports by sending GraphQL through the `execute` tool of the tres-mcp MCP server. It warns of several ways a request can look fine and still leave no report behind.

**A variable has the wrong type.** According to the skill, the BFF (the TRES service that receives these queries) strictly validates GraphQL variable types. A mismatch returns HTTP 400 and no report is created. The failure is easy to overlook because `execute` reports it under an `error` / `error_type` field and not in the GraphQL `errors` array. The correct declarations are:

| Variable | Type |
|---|---|
| `exportFormat`, `exportName`, `currency` | `String` |
| `outputFormat` | `ReportOutputFormat`, not `String` |
| `timestamp_Gte`, `timestamp_Lte` | `DateTime`, not `String` |
| `identifier_In`, `children_Asset_AssetClass_In`, `children_BelongsTo_In` | `[String]`, not `[ID]` |

**A parameter was inlined or renamed.** The BFF looks up export parameters in `info.variable_values` by name. They therefore have to arrive as variables called exactly `exportName`, `exportFormat` and so on. Writing the values as inline literals, or shortening a variable to something like `$ef`, silently creates no report.

**A success response was read as proof.** Generation happens asynchronously in the background. Getting a 200 with `totalCount` back confirms that the query executed and nothing more. The skill treats the existence of the report as something to verify separately, and it treats the file as not ready until polling shows that it is.